**Only about 4% of turns in our Claude Sonnet 5.5 app come after a pause longer than 5 minutes. Which side of the line are we on for the 1-hour prompt cache?**

You are close to it. Working from token counts, Anthropic puts the break-even at about 1 paused turn in 30 for Claude Sonnet 5.5 and Claude Opus 5.5, and prices place other models in the same range. The recommended 1-in-20 trigger adds a margin on top.

Near that zone little is at stake: at 1 in 20, the two durations cost about the same on Sonnet 5.5, within run-to-run variation. The gap widens fast, with the 5-minute setting costing 54% more at 1 in 10. On these two models, also price keep-alive requests when pauses are rare and short.